**Q: The arrow labels in my html-plan state diagram are piling on top of each other. I suspect it's because I let it lay itself out. Am I on the right track?**

You are. In an html-plan `doc-machine`, the block that draws a lifecycle, the layout is automatic when there is no grid, and labels overlap once arrows cross. Add rows of the form `| a | b | . |`, which place the states like ASCII art. Put the main path on the top row and the ways out below it:

```
| scheduled | sending | sent |
| cancelled | failed | . |
```

Here `scheduled`, `sending` and `sent` form the main path, while `cancelled` and `failed` sit underneath as the ways out.